A spreadsheet, slide deck, Word document, or PDF that Claude produced in claude.ai has to be downloaded from its conversation, because Word, Excel, PowerPoint, and PDF files are left out of exports. Other output fares better: the last version of an artifact, subject to a size limit, and the last version of a file written with Claude's file-creation tool come across as output files. Earlier artifact versions are left behind, so users export or download what they need. This partial coverage applies when importing Claude Enterprise history into Claude Desktop on 3P, or Claude Desktop on a third-party provider.